Claude Code v2.1.248 marks a change in how a failed fetch of server-managed settings is reported. Before that version, Claude Code recorded the failure only in the debug log. Claude Code now shows the "Remote managed settings failed to load" warning in interactive sessions and in Claude Desktop's Code tab when an eligible session can't fetch or apply the settings.